**Unmeasured is not zero**

A design variant with `mass: 0` reads as massless instead of unmeasured, and it would win a lower-is-better weight criterion outright. To avoid that kind of error, the `trade-study-report` skill in the claude-for-manufacturing plugin never substitutes zero for a value that is missing. It reports the option as unscored on the affected criterion. The rule covers any value absent from a row's `properties` object, which holds model-computed measurements, and it comes from the plugin's variant manifest contract.